**Q: On call, and federated logins to the Claude API are being refused. Before I start pulling tokens apart by hand, is there a quicker place to look?**

Yes: open the authentication history page in the Claude Console, at `https://platform.claude.com/keys/workload-identity?tab=history`. For recent Workload Identity Federation (WIF) attempts, meaning exchanges of an identity provider's JWT for an Anthropic access token, the page shows three things: the issuer and federation rule that Anthropic evaluated, the JWT claims that it inspected, and the validation step that failed. That information usually removes the need to decode the token and compare claims yourself. One caveat applies: a `401` with no matching entry usually means that Anthropic did not recognize the `federation_rule_id` in the request.